Three freshly issued tokens later, a developer at a car-wash chain still sees `HTTP 403 Forbidden` from the process that should connect Claude to the chain's equipment-status server. The deployment recently moved to a new data center.

When the tunnel client of an MCP tunnel in Claude Enterprise logs this status, a new token doesn't help. The developer should check each restriction that the organization uses:

* **IP allowlist:** If the deployment's egress address, the address that its traffic leaves from, is missing, she asks an Owner to add it.
* **WebSocket upgrades:** If traffic passes through a forward proxy, that proxy has to allow them.
* **Tenant Restrictions:** On a forward proxy, any Tenant Restrictions list must include the organization that the tunnel belongs to.

Given the move, the egress address is a sensible first check.